**`src/security.py` and neighbouring modules**

`src/security.py` in riv2025-long-horizon-coding-agent-demo holds the pre/post tool hooks that form the project's enforcement layer. Its security validation hooks include `bash_security_hook` and `universal_path_security_hook`. Beside it, `src/config.py` stores constants for the model, ports and security allowlists. Other core harness modules in `src/` include `token_tracker.py`, for token usage tracking and cost limits, and `cloudwatch_metrics.py`, for publishing heartbeat metrics.

```
│   ├── config.py                  # Constants: model, ports, security allowlists
│   ├── security.py                # Pre/post tool hooks — the enforcement layer
```